Two teams running the same model saw different outcomes after November 30, 2026. The team calling the Messages API on the Claude API got a 404 `not_found_error`, since the model had been retired on Anthropic-operated platforms that day. The team using Amazon Bedrock (`bedrock-runtime`) could continue, because that partner-operated platform chooses its own dates and still offered the model. Its status there was deprecated, not active, so moving to an active model is still advised. The model in question was Claude Sonnet 4.5.